# How to Model Claude Platform Beta Organization Analytics Types in a Client

A client for the beta organization Analytics API on the Claude platform can mirror the API's small types directly. The steps below use TypeScript.

**Step 1: Declare the string unions.** `BetaAnalyticsContextWindow` has two values. The cost types need separate declarations, since only `BetaAnalyticsGroupedCostType` includes `"session_usage"`.

```ts
type BetaAnalyticsContextWindow = "0-200k" | "200k-1M";

type BetaAnalyticsCostType = "code_execution" | "tokens" | "web_search";

type BetaAnalyticsGroupedCostType =
  | "code_execution"
  | "session_usage"
  | "tokens"
  | "web_search";
```

**Step 2: Add the lines-of-code object.** `BetaAnalyticsLinesOfCode` reports lines added and removed via Claude Code, and both of its fields are numbers.

```ts
interface BetaAnalyticsLinesOfCode {
  added_count: number;   // lines of code added
  removed_count: number; // lines of code removed
}
```

**Step 3: Declare the plugin grouping dimension.** `BetaAnalyticsPluginActivity` gives install and invocation activity for each plugin on a given day, and `BetaAnalyticsPluginGroupBy` lists the three dimensions by which that activity can be grouped.

```ts
type BetaAnalyticsPluginGroupBy = "product" | "rbac_group_id" | "user_id";
```

**Step 4: Plan for unions of named types.** Not every union in the API is made of strings. `BetaAnalyticsFederatedActorProvider` is one of four provider types, covering AWS, Azure, GCP and OIDC. Once those four types are defined in the client, the union reads as follows.

```ts
type BetaAnalyticsFederatedActorProvider =
  | BetaAnalyticsFederatedActorAWSProvider
  | BetaAnalyticsFederatedActorAzureProvider
  | BetaAnalyticsFederatedActorGCPProvider
  | BetaAnalyticsFederatedActorOIDCProvider;
```

Code that handles a federated actor's provider has four cases to cover, while code that handles a cost type has three cases or four, depending on which of the two cost types it receives.